A Zoom Server-to-Server OAuth app, the app type for backend services that need no user interaction, is created in the Zoom App Marketplace at marketplace.zoom.us. The Zoom plugin's Authentication Guide gives four setup steps: open the Marketplace, click **Develop** → **Build App**, select **Server-to-Server OAuth**, and note the credentials. There are three of them: the Account ID, the Client ID and the Client Secret.